"Fit from enrichment" is the label that the lead-triage skill in Anthropic's small-business plugin puts in its caveats for leads whose company data came from Apollo or Clay rather than an associated HubSpot company. Those rows are scored with the same company-fit table as any associated company. The skill instructs Claude never to write the enriched fields back to the CRM from lead-triage. If the owner wants the company records created, Claude offers a `crm-autopilot` hygiene run afterward, behind that skill's write gate.